**Checking my reading of math-proof's siege rules: if a worker proves just the last missing lemma, that counts as proving the whole goal, even though no single file has the full argument?**

Yes, on two conditions. In `/math-proof:siege`, the result file must prove last round's missing statement (the one unproved link in the judge's proof chain) exactly as stated, and the chain must need nothing further. The judge then records the [GOAL] line as PROVED, or REFUTED for a disproof, citing the entries used and the new proof's locator. The verify queries that audit it carry the whole chain: the cited entries' arguments and the new proof, each spliced from its answer file, joined by the derivation in last round's summary.